**Separating "pick the winner" from "report the result"**

Iterating on a Claude app involves two scoring jobs: deciding which round of changes was best, and stating how good the chosen version is. With a large eval, about 150 cases and up, those jobs can go to different cases. One group is scored round after round to make the choice, while another waits until the end to supply the final figure. The first is the validation slice and the second is test, which together with train form the three-way split. It is optional and usually not worth the overhead.